Developers who build, deploy, upgrade or debug React Native apps with Expo can find skills for that work in the Claude plugin marketplace on claude.com. The marketplace presents these skills as the official ones for Expo, and they are packaged together in a plugin that is simply named Expo.